A research assistant schedules a nightly `claude -p` job to summarize lab logs. One morning there is no summary: the job quit right away. When she opens Claude Code by hand on the same machine, it asks her a question instead of quitting.

Both symptoms come from a `~/.claude.json` file that can't be parsed, which Claude Code calls a Configuration error. What happens next depends on the circumstances:

- **Interactive session:** Claude Code asks whether to exit and fix the file, reset to the default configuration, or restore a backup. The restore choice depends on it finding a usable backup.
- **`claude -p`:** Claude Code exits by default.
- **Blank file and no backup to restore:** Claude Code starts with default settings.

She can resolve the error through the interactive prompt, which her unattended job never gets.